**I've wired up plenty of integrations before, so I mostly want the surface area. What can Claude actually call once Mentimeter's plugin is added?**

The Menti plugin by Mentimeter, listed in the Claude marketplace for making interactive Mentimeter presentations, provides eight tools:

- `create_presentation`
- `get_presentation`
- `get_presentation_results`
- `list_presentations`
- `list_themes`
- `modify_presentation`
- `modify_presentation_settings`
- `show_presentation_preview`

Seven of the eight names refer to presentations, and `list_themes` is the exception. Changes are split across two separately named tools, `modify_presentation` and `modify_presentation_settings`, and results have their own tool, `get_presentation_results`, apart from `get_presentation`.